After a long career training hotel staff, a hospitality consultant wants his expertise to be useful to people working with AI, but he can't program and sees no obvious way in. Agent skills are one route, according to Andrew Qu, Chief of Software at Vercel, who built the skills.sh registry on Anthropic's open Skills spec. In an interview with Anthropic, Qu said: "Skills have opened up the door for non-technical people with a background in a specific field to contribute to the AI ecosystem." What such a person brings is knowledge of a process. Qu said he had seen people make a skill for anything that is a process someone wants to embed into an agent, and that non-developers wrote some of the most popular skills.